An ARN or an `anthropic.` prefix in a config file marks a model name written in the Amazon Bedrock style. Neither form exists on Claude Platform on AWS, even though access and billing run through an AWS account. Replace such a value with the identifier that the first-party Claude API uses: `claude-haiku-4-5` for Claude Haiku 4.5, for instance, or `claude-sonnet-5-6` for Claude Sonnet 5.6.